**Our game appends a `developer` message saying "the player is now in chapter two" after turn ten. With OpenAI the timing mattered. Will Claude see it at that point?**

Through Claude's OpenAI SDK compatibility layer, it won't. The OpenAI API permits `system` and `developer` messages anywhere in a chat, but this layer hoists them. It collects all of them, joins them with a single newline (`\n`) between each, and sends the resulting string as the top-level `system` field, ahead of every message. Your chapter note therefore lands alongside the opening instructions, and its place after turn ten is lost. If the instruction must arrive partway through, use mid-conversation system messages in the native Claude API.